Two or three short lines on screen may stand for a long stretch of Claude's reasoning, and the bill reflects the reasoning. On the Claude Messages API, you pay for the full thinking tokens no matter how little status text the stream displayed. Budget accordingly when a streaming request sets `thinking.display` to `"titles"` to receive thinking titles, which are in beta.